`Content-Disposition` supplies a file name when a plugin version's archive is downloaded through the Claude Enterprise Plugins API (`GET /v1/organizations/plugins/{plugin_id}/versions/{version}/content`), but that name is derived from the plugin's name and is not unique. Build the file name from the plugin ID and version ID instead, for example `plugin_01Hq3vX8kZcN2mB7pR4tY9wL_pluginver_01Km7tL4pR9xF5sU2zV3jP6q.zip`. After saving, check that the archive opens. A download that ended early can still carry status `200`, and the response does not state how large the archive is.